Overnight, Dana's agent drafted a pagination contract, and nobody was watching the live output. This morning she wants to know how many times it asked the bigger model for help and needs a handle on each of those exchanges.

The session's event log in Claude Managed Agents (beta header `managed-agents-2026-04-01`) has the answer. The bigger model is an advisor, and a consultation is not an `agent.tool_use` event. It appears as a thread lifecycle that starts with `session.thread_created`, with `agent_name` set to `anthropic.advisor`. Filtering for those events yields one thread id per consultation. In the Python SDK (`anthropic>=0.121.0`):

```python
BETAS = ["managed-agents-2026-04-01"]
advisor_thread_ids = [
    ev.session_thread_id
    for ev in client.beta.sessions.events.list(session.id, limit=1000, betas=BETAS)
    if ev.type == "session.thread_created" and ev.agent_name == "anthropic.advisor"
]
```

Each id can then be used to retrieve the thread and read its `usage`.